**Icon style inside an MCP App**

Icons within the UI of an MCP App, an interactive interface shown in a Claude conversation, follow three guidelines. They are monochromatic and outlined. Their color matches the host's icon color tokens, which belong to the palette that Claude's client provides. They also support understanding rather than being essential to it, so the meaning of a control or a piece of content should not rest on the icon alone.